**Imitating a team within one browser in Canopy**

A team can be imitated by creating several users locally and switching from one to another. Issues are then assigned across those users, and a view can be narrowed by assignee. The arrangement comes with a stated note that all of the users share the same browser storage. It is called multi-user simulation in the build plan for Canopy, the JIRA-like project management app specified in `prompts/canopy/BUILD_PLAN.md` of Anthropic's archived repository `riv2025-long-horizon-coding-agent-demo`.